**The "must be omitted" exception to fallback credit matching**

The "must be omitted" error marks an exception to the rule that a retry in Claude's fallback credit beta (`fallback-credit-2026-07-01`) must match the refused request:

```text
fallback_credit_token: {fields} must be omitted from the retry to redeem the token
```

It appears when the fallback model doesn't accept settings that the refused request used, and `{fields}` lists them. The token is still good. Remove those fields and resend with the same token.